**Looking up a single Slack access set from code**

An internal dashboard at a university IT department shows how Claude is set up for Slack. Priya, who maintains it, has been pasting the name and description of one access set into the page by hand, and her copy keeps going stale.

The access set is a Claude Tag Bundle, a named set of connectors, Plugins, repositories, credentials, and domains that Claude can use in a Slack channel or workspace. The Get Bundle endpoint, part of the Claude API's beta organization API, retrieves exactly one Bundle:

```
GET /v1/organizations/claude_tag/bundles/{bundle_id}
```

Priya puts the Bundle's identifier, which starts with `capp_`, in place of `{bundle_id}`. The response is a `BetaClaudeTagBundle` object, and her dashboard reads `display_name` and `description` from it. What the Bundle grants is not part of this response; separate endpoints return its Plugins, repositories, credentials, and domains.